**Q: My CLAUDE.md has a long release checklist in it, and I also paste the same review steps into Claude Code every few days. Is there a better home for this stuff?**

Both belong in skills. A Claude Code skill is a `SKILL.md` file of instructions, and it fits two situations that you've described: instructions, checklists or multi-step procedures that you keep pasting into chat, and sections of CLAUDE.md that have grown into a procedure rather than a fact.

The practical difference is when the text loads. Unlike CLAUDE.md content, the body of a skill loads only when the skill is used. Your release checklist can therefore be long and detailed, and it costs almost nothing until you need it.